The owner of a print shop is irritated to learn that his contract tool won't simply tell him to sign, and he suspects the company is covering itself. The cold-start-interview skill in Anthropic's commercial-legal plugin (repository anthropics/claude-for-legal) answers that suspicion when it explains how it treats non-lawyers, for whom it frames outputs as research and pauses before steps with legal consequences. Its script says "This isn't a disclaimer." It describes the behavior as the plugin knowing the difference between what it is good at, which is research, organization and structure, and licensed legal judgment about his specific situation, which a tool can't give. The script adds a point about cost: "A few hours of a lawyer's time at the right moment is usually cheaper than the mistake."